Before writing any integration code, a platform engineer at a game studio wants to see from her terminal how the studio's Claude security controls currently rate. A single cURL command against the Compliance API's Security posture results endpoint shows her the raw data:

```bash
curl --fail-with-body -sS \
  "https://api.anthropic.com/v1/compliance/organizations/91012d09-e48b-438e-a489-1bebfd8fa6f9/security_posture" \
  -H "x-api-key: $ANTHROPIC_COMPLIANCE_ACCESS_KEY" \
  -H "anthropic-version: 2026-10-21"
```

She replaces the UUID in the path with her own organization's `uuid`. The `x-api-key` header carries a Compliance Access Key, read here from an environment variable, that covers the organization and holds `read:compliance_org_data` or `read:org_audit`. The `anthropic-version` header is required, and this example sends `2026-10-21`. The request is a plain `GET` with no query string. What comes back is one unpaginated JSON object whose `controls` array holds the results for that organization.